**Choosing the subject of a competitive landscape analysis**

Building a competitive landscape analysis requires a subject, either a company or an industry. One command in the financial-analysis plugin of anthropics/financial-services, Anthropic's Claude for Financial Services repository on GitHub, gets that subject in one of two ways. When the user passes a company or industry as an argument, Claude is instructed to use it; when the argument is missing, the instruction is to ask what the user wants to analyze. For the analysis itself, Claude is told to load the `competitive-analysis` skill. The command holding these instructions shares the skill's name: `competitive-analysis`.